`ANTHROPIC_PROFILE` is the environment variable that selects the credential profile when Anthropic's Terraform provider, `anthropics/anthropic`, runs in a pipeline against the Claude API. The profile it names should be a Workload Identity Federation profile, which is the recommended pipeline credential for this beta provider. An API key is only a fallback. The recommendation is specific to the Claude API: on Claude Platform on AWS and on Claude Models on Google Cloud (Anthropic managed), the provider uses the cloud's credentials instead.